Microsoft 365 is one of the four supported connectors of the Claude for Manufacturing plugin. According to the plugin's `known-systems.md` reference, connecting it takes one documented step: the user enables the Microsoft 365 connector in Claude's connector settings. The connector covers documents, mail and the export folder. The row reads: "Enable the Microsoft 365 connector in Claude's connector settings. Documents, mail and the export folder".